After twenty years in a kindergarten classroom, a veteran teacher feels like a beginner whenever AI comes up, as though she needs a whole new ethical code. The Claude Academy course AI Fluency for K-12 Educators starts from a different premise: a teacher's values already guide their teaching, and the work is to connect those values to AI. The course names two ways to do it. The first is to decide what the teacher won't delegate, that is, won't hand to AI. The second is to decide what "useful" means in their own practice. Because this teacher prizes knowing each child personally, she might keep relational feedback for herself and define AI as useful when it helps her explore ideas or get unstuck.